**Decision guide: spoken or silent video in the QuickDesign CLI skill**

The `quickdesign` skill in the anthropics/claude-plugins-community repository teaches Claude to generate AI images and videos through the `quickdesign` command-line tool. A request for a UGC video, meaning a clip styled like a creator's own user-generated content, can be met with a spoken clip or a motion-only clip. The skill tells Claude to read the brief and take one of three routes.

*Does the brief point to speech?* The strong signals are "talking-avatar", "creator says", "voiceover", "explainer", "ad with script", or a script that the user supplied. Claude skips the format question, builds the script, places it in the plan summary shown before generation, and generates with `generate_audio: true` and the quoted speech inline.

*Does the brief point to silence?* The strong signals are "OOTD reveal", "motion only", "no audio", "B-roll", "Pinterest aesthetic", or a wish for a reel of animated static images. Claude goes ahead with the silent format and again skips the format question.

*Is it unclear?* A bare "UGC video", "promo video" or "ad video" must not be resolved by a silent default. Claude calls the `AskUserQuestion` tool with two options: spoken, with a draft hook of 4-8 words, or silent with overlay text added in post. It recommends whichever suits the brief better.

One condition applies whenever the spoken route is taken: generation never starts without quoted speech in the prompt. The skill warns that a generic action prompt with no quoted lines yields silent video or model-babbled phonemes, which wastes credits. A user who gave no script gets 4-12 seconds of dialogue drafted by Claude to fit the brief, shown in the plan summary before Claude proceeds.